**Example of a plain-text document block with citations on? Claude API, Python.**

This one sends a returns policy held in a string variable named `returns_policy`:

```python
{
    "type": "document",
    "source": {
        "type": "text",
        "media_type": "text/plain",
        "data": returns_policy,
    },
    "title": "Returns policy",
    "citations": {"enabled": True},
}
```

`data` holds the document's text as a string. The `title` shows up in each citation that comes back, although Claude can't cite the title itself, only the text in `source`. The last field switches on citations, meaning Claude's answer includes quotes from the document and their locations. When a request contains several document blocks, repeat the `citations` field in each, since mixing enabled and non-enabled blocks returns an error.